A city library wants long reading guides for thousands of titles and submits them to Claude as an Amazon Bedrock batch inference job. Some guides are cut off, so a developer proposes a second batch job that would finish them.

Continuing a stopped turn is what Resumable Messages (beta, header `resumption-2026-10-08`) does: a response returns a resumption token, and the next request sends it back. Batch inference jobs on Amazon Bedrock take part in neither half. A request inside such a job is given no token and isn't allowed to send one, on `bedrock-mantle` and `bedrock-runtime` alike. Guides that need resuming have to run as requests outside a batch job, which on `bedrock-runtime` means the InvokeModel API.

Message threads offer no way around this. Amazon Bedrock doesn't provide them, with Resumable Messages enabled or not.